**Which shell should start the new supervisor?**

The choice of shell matters when you restart Claude Code's supervisor, the background service behind agent view (a research preview), to clear a `Not logged in` message on a background session. People whose credentials live in an environment variable need to launch the fresh supervisor from a shell that has the variable set. In practice, after stopping the old supervisor, run this command in that shell:

```bash
claude agents
```

The rule covers authentication by environment variable in general, with `CLAUDE_CODE_OAUTH_TOKEN` as one example.